**Q: Is the Couchbase plugin in the Claude plugin marketplace the official one? And what does it contain?**

Yes. The Claude marketplace listing describes it as the "Official Couchbase plugin (MCP Server + Skills)." As that label says, it has two kinds of parts. The first is the Couchbase MCP (Model Context Protocol) server, the component that gives access to a live Couchbase cluster. The second is a set of skills, each covering one kind of Couchbase task, such as designing data models, setting up the server, writing queries from plain-English questions or tuning slow queries. The listing presents the two together, with the plugin's work grounded in the user's real cluster via the Couchbase MCP server.